Before storing a value from a Claude API response, a museum audio-guide backend wants proof that the value really arrived as text. If it arrived as something else, the team would like to load it into a class of their own.

`JsonField`, the raw-value wrapper that the Anthropic Java SDK returns from underscore-prefixed response methods such as `_id()`, covers both steps. `asString()` returns an `Optional<String>`, which checks whether the value was provided as a string. Other methods include `asNumber()` and `asBoolean()`. When the value isn't the documented type, `asUnknown()` combined with `convert()` tries to deserialize it into a custom type.

```java
import java.util.Optional;
import com.anthropic.core.JsonField;

JsonField<String> id = client.messages().create(params)._id();

Optional<String> jsonString = id.asString();

Optional<MyClass> myObject = id.asUnknown().map(value -> value.convert(MyClass.class));
```

`MyClass` is a placeholder for the team's own class, and `params` is the request's `MessageCreateParams`.